# Unanswered approval prompts in Claude tab scheduled runs

Two hours is how long an approval prompt waits in a scheduled run in the Claude tab of Claude Desktop on third-party (3P). The user is notified when the run pauses at the prompt, and the wait pushes back the task's next scheduled run. If nobody responds in time, the prompt is declined, and any further prompts in that run are declined immediately with no new wait. The run doesn't stop. It continues minus the affected steps and reports **Scheduled task skipped a step**.